Support lead Dmitri manages customer accounts through a spreadsheet and a string of messages to engineers. He has been promised a proper staff tool, but he doesn't want it built before his agents confirm that the steps make sense. Looks matter little to him at this stage.

Claude Design works well for internal tools such as admin panels and moderation queues. People can click through the prototype and see whether the steps work before the screens are polished. Dmitri describes the tool in a conversation:

```text
Design an admin panel for managing user accounts: a searchable table with filters for plan type and status, and a detail drawer that shows account history and lets you modify permissions.
```

After he shares the design, his agents can click through it and tell him where a step is missing.